**Q: Removed the telemetry destinations beta header from my Claude API calls. Now `delivery_health.last_error` is missing. Renamed?**

Yes. Once `anthropic-beta: telemetry-destinations-2026-08-11` is gone, the API that manages OpenTelemetry destinations (the endpoints that receive your spans) nests three delivery health fields under `traces` and renames one delete field:

| With the beta header | Without it |
| --- | --- |
| `delivery_health.last_error` | `delivery_health.traces.last_error` |
| `delivery_health.last_success_at` | `delivery_health.traces.last_success_at` |
| `delivery_health.last_error_at` | `delivery_health.traces.last_error_at` |
| `id` in a delete response | `telemetry_destination_id` |

The last row is easy to miss. If your code confirms a deletion by reading `id` from the response, switch it to `telemetry_destination_id`.